A subtitle-translation service shows customers a quote before each job, based on the size of the input. Right now it guesses from the character count. The developer wants a proper measurement before sending the file to Claude Mythos 5.2 on Amazon Bedrock.

Token counting is the Claude Platform feature for that, and it is GA on Amazon Bedrock in general. For Claude Mythos 5.2 and Claude Fable 5.2 on Bedrock, however, its status is unconfirmed. Unconfirmed is not the same as unsupported: it means that availability was not verified either way.

Bedrock serves these two models on the `bedrock-runtime` endpoint only, so the general Bedrock status doesn't settle the matter. The developer should verify that token counting works for Claude Mythos 5.2 on Bedrock before building quotes on it, and keep the character estimate until then.